**Q: What goes inside `permission_policy` for MCP and memory tools on `anthropic_beta_bedrock_agent`? A string?**

A: It holds attribute objects rather than a string. In the Anthropic Terraform provider's resource for a Managed Agents agent on Amazon Bedrock, a `permission_policy` block accepts three optional objects: `always_allow`, `always_ask` and `auto`. The schema lists no nested fields for any of the three, so each is written as an empty object:

```terraform
permission_policy = { always_ask = {} }
```

That shape is the same under `tools.mcp_toolset.configs` (a single MCP tool), `tools.mcp_toolset.default_config` (the default for tools from an MCP server) and `tools.memory_toolset_20261030.configs` (a single tool in the memory toolset).